The override rule in `document-format.md`, part of Anthropic's Small Business plugin, is stated as follows: "preference decides the courtesy copy; a genuine external requirement is never optional." A courtesy copy is a file that existed purely as a convenience format. When an owner states a preference for HTML, only those courtesy files are dropped. A file that the mechanism requires, such as a document needed for e-signature, is never removed by the preference.